To give clients its data infrastructure, its own AI products, and production agents as a single governed engagement, the data and AI company JAKALA built an integrated delivery model. Claude supplies the reasoning for it in two places, as Anthropic's case study describes: on more than 3,000 seats used by JAKALA employees, and within the agents running in client environments. JAKALA calls this model the AI Factory and treats it as its flagship offering.